To hand every user a prepared project that already held instructions for Claude, administrators of third-party (3P) Claude Desktop deployments gained an option on 2026-12-29 in v20.10192.0. Users received their own copies, and a copy that a user had modified no longer received the administrator's later changes, while untouched copies did. The setting that defined these projects was `managedProjects`.